Andrew Qu is Vercel's Chief of Software and the builder of skills.sh, a registry where developers discover and install agent skills, built on top of Anthropic's open Skills spec. In a Q&A with Anthropic, Qu was asked what had surprised him most about what people were building with skills. His answer concerned authorship: some of the most popular skills on skills.sh had been written by non-developers. He described this as the most surprising thing he had seen and added that he thought it was amazing.